Signed in with organization-wide rights, the developer of a car-wash membership assistant tries to narrow Terraform to one workspace by writing that workspace's ID into the provider settings.

The beta Anthropic Terraform provider (`anthropics/anthropic`) doesn't allow this on the Claude API: a provider block that uses an organization-level credential, such as an `org:admin` login, can't set `workspace_id`. The argument doesn't normally choose the workspace at all, because the credential does.

One exception exists, from provider 0.2.0. An API key that isn't scoped to a workspace, and isn't an Admin API key, acts in the workspace that `workspace_id` names. Since this developer is using an admin login, the exception doesn't apply. The organization-level block drops `workspace_id`, and work inside the workspace, such as Claude Managed Agents resources, uses a credential that acts in one workspace.